**Prefix and cache breakpoint**

The prefix, in Claude API prompt caching, is the part at the start of the prompt that repeats from call to call. It includes the tools, the system prompt and prior messages. A prefix ends at a cache breakpoint, which is the marker for how much of the prompt to cache. Prompt caching stores that content so later calls don't need to reprocess it.